The write-spec skill, from Anthropic's product-management plugin, begins by asking the user what they want to spec, and it accepts any of four kinds of answer. A feature name works, such as "SSO support". So does a problem statement, such as "Enterprise customers keep asking for centralized auth". A user request like "Users want to export their data as CSV" is accepted, as is a vague idea like "We should do something about onboarding drop-off".